**Q: Claude Desktop + Enterprise Admin Console. Which Anthropic hosts does the app call, and when?**

Expect calls to `api.anthropic.com` and `claude.ai`, plus the extra hosts that the sign-in pages use:

- **Every launch:** Claude Desktop contacts `api.anthropic.com` to check the user's sign-in and download the configuration your administrators saved.
- **While running:** it contacts `api.anthropic.com` again every 10 minutes by default, looking for configuration changes.
- **At sign-in:** it contacts `claude.ai`. The sign-in pages also pull scripts and browser checks from other required hosts, so `claude.ai` isn't the only host involved in signing in.

The 10-minute figure is the default interval for the configuration check.